Chidi administers a shared Linux server for a proteomics team and likes to know where every tool writes its output. While connecting the server to Claude Science, he pauses at a prompt about saving results.

That prompt is part of setup for remote control, the one-command method that connects a machine to Claude Science over HTTPS. Pressing Enter selects the default, `~/claude-science-work`. He can type a different location instead, as long as it is a new folder outside the data folders.

His choice doesn't redirect everything. Reports and exports stay in `~/claude-science`, whatever results folder he picks. On Linux, copies of finished files stay in `~/claude-science` as well. When a teammate later asks where a report went, Chidi knows to look in `~/claude-science` rather than in the results folder.